**Where "Claude Tag has been turned off for your Claude organization" appears**

The Claude Tag reply beginning "Claude Tag has been turned off for your Claude organization" shows up on every Slack surface: channel mentions, direct messages (DMs), and the pairing command `@Claude connect`. Its parenthetical identifies the organization whose setting failed the check. Normally it points to the organization the Slack workspace is connected to. In a DM it instead names the organization that the user's connected claude.ai account belongs to. The **Enable Claude Tag in Slack** switch to inspect is the one in whichever organization the parenthetical indicates.